To replicate financial work in an evaluation, finance professionals wrote 928 open-ended research tasks spanning valuation, comparables, M&A, earnings quality, and screening. Models tackling them have tools and work open-book, the way a person in finance does. The company behind the effort is Rogo, whose AI platform serves investment banks, private equity firms, and other financial firms, and the benchmark is called BigFinance Bench.